**Testing a Claude eval pipeline before the grader exists**

A Claude evaluation pipeline can run end to end even when its grader, the logic that scores Claude's output, has not been written. Assigning one fixed number to every result confirms that test cases flow through Claude and come back as structured records. Those numbers measure nothing, and real evaluation logic must take their place. The Claude Academy course "Building with the Claude API" uses this technique in its Python function `run_test_case`, where a hardcoded score of 10 follows the `run_prompt` call that fetches Claude's output.

```python
def run_test_case(test_case):
    output = run_prompt(test_case)
    # TODO - Grading
    score = 10
    return {"output": output, "test_case": test_case, "score": score}
```